`thinking_delta` and `text_delta` are two values of `event.delta.type` in a Claude API stream read with the Anthropic Python SDK. They appear on events where `event.type == "content_block_delta"`, which carry incremental content. For a `thinking_delta`, the content is in `event.delta.thinking`. For a `text_delta`, it is in `event.delta.text`. Below, `stream` is the object opened by `client.messages.stream(...)`.

```python
for event in stream:
    if event.type == "content_block_delta":
        if event.delta.type == "thinking_delta":
            print(event.delta.thinking, end="", flush=True)
        elif event.delta.type == "text_delta":
            print(event.delta.text, end="", flush=True)
```